Scaling one's judgment through AI agents instead of through headcount, the number of people on a team, is something a senior individual contributor (IC) can do, according to a webinar listing on Anthropic's claude.com site. The same listing says this changes the dynamic between ICs and managers. Both points are on the agenda of a December 17, 2026 guest lecture by Grab's Ryan Law, whose views are his own and not Anthropic's, titled "Back to Individual Contributor (IC)".